**What does the BlueConic plugin in the Claude marketplace actually do?**

The BlueConic plugin connects Claude to your BlueConic CDP (customer data platform) so that you can explore your tenant's data from Claude. It does this through MCP tools, meaning tools that Claude calls over the Model Context Protocol. The listing describes those tools as dynamically generated: "Connect Claude to your BlueConic CDP and explore tenant data through dynamically generated MCP tools." The plugin appears in the Claude marketplace under the name BlueConic, and its page has an "Add to Claude" button for adding it.